When the drive holding the application-data directory has under roughly 16 GB free, the download of the virtual machine used for tasks can be refused by Claude Desktop. Administrators deploying Claude Desktop on third-party (3P) should leave more room than that on this drive. At least 25 GB free is the recommendation for Linux (beta) devices, while at least 20 GB free is the recommendation for Windows and macOS devices.